**Where do I go to change or turn off an On-Call Kit routine, and who's allowed to?**

You do it in the channel itself, and anyone there can. Routines in Anthropic's On-Call Kit (anthropics/oncall-kit) are the standing instructions pasted into a channel for Claude, such as the weekly handoff or the morning sitrep. The kit's `templates/routines.md` names three ways to manage them. You can ask "what routines are set up here?", you can describe the edit you want, or you can ask to disable a routine by name. The template's example for the last one uses a placeholder name:

```
disable the {{Friday rollup}}
```

All three actions are open to everyone in the channel, and the kit states that this is by design.